A parent organization key never receives copies from the Compliance API Activity Feed. Copies are the per-organization entries recorded for linked organizations, and adding `organization_ids[]` to the request does not make them appear. The key can read the original activities when the request omits that filter, as in this cURL call:

```bash
curl --fail-with-body -sS \
  "https://api.anthropic.com/v1/compliance/activities?limit=100" \
  -H "x-api-key: $ANTHROPIC_COMPLIANCE_ACCESS_KEY" \
  -H "anthropic-version: 2026-10-21"
```

To get a linked organization's copies, send the request with a key restricted to that one organization.